Anthropic's 2026 Agentic Coding Trends Report predicts a shift in the economics of software development: total cost of ownership will decrease. The report ties the decrease to three developments. Agents augment engineer capacity, project timelines shorten, and faster time to value improves return on investment. The prediction belongs to Trend 6, "Productivity gains reshape software development economics."